**I copied my Mac's `allowUnixSockets` list to a Linux machine, and Claude Code's sandbox still blocks the socket. Did I get the path wrong?**

The path isn't the issue: Claude Code ignores `sandbox.network.allowUnixSockets` on Linux and WSL2. There the sandbox uses a seccomp filter that blocks `socket(AF_UNIX, ...)` calls and can't inspect socket paths. To permit Unix sockets on those platforms, use `allowAllUnixSockets`:

```json
{
  "sandbox": {
    "network": {
      "allowAllUnixSockets": true
    }
  }
}
```

This is much wider than your macOS list. It opens every Unix socket, including the Docker socket, which can give control of the host. It also permits VM sockets (`AF_VSOCK`), and on WSL2 it reopens the interop socket that launches Windows binaries.